**Uploaded the wrong PDF to Claude from my Ruby script, oops. Can I look up details about a stored file and get rid of it?**

Yes, the Claude Files API has a method for each job in the Anthropic Ruby SDK. `client.files.retrieve_metadata` fetches a file's metadata, and `client.files.delete` removes a file. They live on the same `client.files` object as the other three methods: `upload` for sending a file, `download` for fetching one that Claude generated, and `list` for enumerating files, which pairs with `auto_paging_each`. For your mistake, check the file with `retrieve_metadata`, remove it with `delete`, then call `upload` with the right PDF. None of this needs a beta header, since the Files API is out of beta, but it does need SDK 1.64.0 or later.